Customers of a laundromat chain ask a chatbot which dryers are free. The machine data comes from a remote tool server, and the Go developer wants a counter of failed lookups on his operations screen, along with the exact payload of each one for debugging.

The chatbot uses the MCP connector, a beta Claude API feature that lets Claude call an MCP server's tools. In the Anthropic Go SDK, the result of such a call arrives in `response.Content` as `anthropic.BetaMCPToolResultBlock`. Its `IsError` field flags an error, and `b.JSON.Content.Raw()` returns the raw content.

```go
failures := 0
for _, block := range response.Content {
    switch b := block.AsAny().(type) {
    case anthropic.BetaMCPToolResultBlock:
        if b.IsError {
            failures++
        }
        fmt.Println("result:", b.IsError, b.JSON.Content.Raw())
    }
}
```

Here `response` comes from `client.Beta.Messages.New`, sent with `anthropic.AnthropicBetaMCPClient2025_11_20` in `Betas`.